**A 400 from a session that looks quiet**

Requests to modify a Claude Managed Agents session (beta) can fail even when nothing seems active. An archive or delete might get a 400 whatever the session's status, if a dynamic workflow run is still open. A `sessions.update()` that changes `agent` gets a 400 whenever a run is open, including a paused one, and interrupting first doesn't help because interrupts end no runs. The code that names this condition, which a refused archive or delete can carry in `error.details.error_code`, is `workflow_run_open`.